**Q: I assumed the automatic reply drafts in Superhuman Mail were written in a generic, one-size-fits-all style. Is that how they work?**

No, not as the product is described. The feature is called Auto Drafts, and the Superhuman Mail listing in the Claude marketplace says that it "Drafts replies in your own voice, so you can respond faster." The drafts are meant to sound like you, and the stated purpose is to shorten the time it takes to answer.

The same idea appears among the listing's example uses in Claude, where drafting emails in your voice and tone is shown with the request "draft an email introducing myself to the new team". Auto Drafts is listed alongside Auto Labels and Auto Archive.